In the router of a board-game rules explainer written in Python sits this helper, called whenever the conversation moves to another Claude model:

```python
content = [b for b in content if b["type"] != "thinking"]
```

Its author meant to spare the next model from blocks it might not understand. Under preserved thinking, this filter is itself a cause of breaks: stripping thinking on a switch can be reported as `predecessor_missing`, because each block's signature also records the previous thinking block.

Delete the helper and never strip thinking on a model switch. The API already handles unreadable blocks through its model check, dropping a block that the current model cannot read instead of rejecting the request. Send the same `messages`, thinking included, to each model, leaving out only `role: "system"` messages for a model that rejects them.